The Compliance API's Activity Feed is where edits to a Claude organization's IP allowlist are logged, provided you have set up the Compliance API. It records each range that a request adds or removes. Without it, a Claude Console organization has no record of who changed the list. A write through the IP allowlist endpoints of the Admin API (beta) can block the system that reads the feed, so set an alert for when that system gets a 403.